A model can't continue from paragraphs that it was never shown. In the Resumable Messages beta for the Claude API, the model that replaces a refusing one sees refused text only when a tool result comes later than that text. It therefore starts the remaining text over. Consider a turn with no tool use at all: none of the refused prose has a tool result after it, so the replacement model begins that prose again. The new version is placed after the `fallback` block, the marker of the change of model.